**Q: We're brand new to Claude for Manufacturing and only have a single day of data loaded so far. I'm guessing the morning report just leaves out the week-over-week comparison until there's something to compare?**

Your guess is right. The daily-production-report skill in Anthropic's Claude for Manufacturing plugin normally lists week-over-week movers drawn from history, either the day records written by `morning-plant-pulse` or the exports. When there is no earlier day in the history or in the exports, the skill tells Claude to skip week-over-week. The movers table is omitted entirely from the report's detail in that case.